**When the audit evidence is in tickets**

A DevOps engineer, Sunil, needs to show auditors that his team follows its change management procedure. The proof is half a year of Jira tickets, and he has been taking screenshots of them one by one to drop into the audit folder.

For web-based tools, Claude in Chrome is the fit. When change management or incident response evidence lives in Jira, ServiceNow or another web tool, Claude can read it directly from the browser. With the tickets open, Sunil writes:

```
I have Jira open with our change management tickets. Pull
the last 6 months of change requests and create a summary
document showing we follow our change management procedure.
```

This complements Claude Cowork's work on local audit files in Claude Desktop: folder access covers the documents on his computer, and Claude in Chrome covers the records in the web tool.